**Reading older networking modes in environment records**

A value of `"custom_only"` or `"package_managers_and_custom"` can turn up on older environment activities in the Claude Compliance API feed (`GET /v1/compliance/activities`). Both are earlier forms of `limited`, so a report that counts limited-networking environments should account for them. The other possible values are `"limited"` itself, `"unrestricted"` and `"unspecified"`. All five describe the networking mode of an Anthropic-hosted environment and are stored in the `networking_type` field of its `anthropic_cloud` config.